Significantly more chats with Claude for every teammate was one of the benefits Anthropic described on May 1, 2024 for teams. The baseline it used was Claude Pro: each user would get greater usage than the Pro plan offers. That per-user increase was the first item in Anthropic's feature list for its new plan for teams, the Claude Team plan.